**Q: Reordering. How does Katana in Claude help?**

The Claude marketplace listing for Katana Cloud Inventory, inventory management software for product businesses, covers this under "Plan purchasing." It describes two steps. First, you get sales speed and days of cover for a brand or a supplier. Sales speed is how quickly items are selling, and days of cover is how long the current stock would last. Then you get the purchase order, which the listing describes as "ready to create." The figures can be scoped either way, so a buyer can look at one brand's products or at what comes from one supplier before moving on to the order.